The container ID is a value that a manual tool loop on the Claude Messages API has to carry forward, including loops written with the Anthropic Go SDK. As soon as a response has a container, each later request must send that container's ID. The rule also covers the request that resumes a `pause_turn`, the stop reason returned when a server-side tool hits its iteration limit.